**"Close the loop" in the fraud-detection skill**

"Close the loop" is the eighth and last step of the fraud-detection skill in Anthropic's anthropics/healthcare repository, and it is optional. It points Claude to `${CLAUDE_PLUGIN_ROOT}/skills/fraud-detection/PROPOSE-DETECTORS.md`. Following that file, Claude mines the run that just finished for two things: candidates for new detectors (the skill's deterministic screening modules) and payer-specific checks to apply at adjudicate time, the stage where findings that need judgment are reviewed.